Tomasz, an infrastructure lead at a game studio, wants Claude's Slack sessions to run on machines his team hosts, and he needs to know where to point them.

The Anthropic Terraform provider handles this with `settings.environment_id` on the `anthropic_beta_claude_tag_slack_workspace` resource. The string names the environment Claude's sessions run in, and it accepts two kinds of identifier. One starts with `env_` and names an active environment of the organization. The other starts with `ccpool_` and names a self-hosted runner pool of the organization, which must be a pool that every member may use.

Tomasz puts his pool's `ccpool_` identifier in `environment_id`, after confirming that all members can use it. Null clears the setting so that it is inherited. One exception matters: the API refuses to clear an `environment_id` that names a restricted runner pool, in which case the apply fails and changes nothing.